After bumping Anthropic's main TypeScript library to its first stable major version, a developer at a travel itinerary company notices two copies of it in the lockfile. One is new, and the other is an old release nobody asked for. The project also uses `@anthropic-ai/vertex-sdk`, which was left untouched.

That untouched package pulled in the duplicate. Five companion packages are tied to the version of `@anthropic-ai/sdk`:

- `@anthropic-ai/bedrock-sdk`
- `@anthropic-ai/vertex-sdk`
- `@anthropic-ai/foundry-sdk`
- `@anthropic-ai/aws-sdk`
- `@anthropic-ai/google-cloud-sdk`

Their v1 releases need v1 of `@anthropic-ai/sdk`, and their earlier releases need a version below 1. When one stays behind, the package manager installs a second, older copy of `@anthropic-ai/sdk` for it.

The travel developer fixes this by moving `@anthropic-ai/vertex-sdk` to v1. In a migration to Claude API version `2026-10-21`, which `@anthropic-ai/sdk` 1.0.0 is the first to use, any companion package belongs in the same upgrade.